**Why do I see both May 2025 and August 2025 given as the cutoff for Claude Opus 4.5? Which is right?**

Both are correct, because they measure different things. May 2025 is the reliable knowledge cutoff of Claude Opus 4.5: the date through which the model's knowledge is most extensive and reliable. August 2025 is its training data cutoff. When you need to judge how far you can lean on what Claude Opus 4.5 knows, May 2025 is the figure to use. Neither one is the release date, which was November 24, 2025. If you need more recent knowledge, Claude Opus 5.6, the recommended replacement for the deprecated Claude Opus 4.5, has a reliable knowledge cutoff of October 2026.